Booking, lookups and call transfers are examples of things a Vapi voice agent does during a call by using tools. Those in-call tools can be created and edited by Claude, working in the user's account on the Vapi voice AI platform. The capability comes from the Vapi MCP connector, whose tool list includes `get_tool` and `create_tool` for this purpose.